**Q: How do I find out when the OAuth credential for an MCP server stops refreshing in Managed Agents?**

Subscribe a webhook endpoint to `vault_credential.refresh_failed`. Claude Managed Agents fires it when an MCP OAuth credential stored in a vault fails to refresh, and the payload identifies the credential in `data.vault_credential_id`.

With the Python SDK in a Flask handler, verify the delivery against the raw body and then branch on the type. Here `client` is `anthropic.Anthropic()` and `alert_oncall` is your own function:

```python
event = client.beta.webhooks.unwrap(
    request.get_data(as_text=True),
    headers=dict(request.headers),
)
data = event.data
if data.type == "vault_credential.refresh_failed":
    alert_oncall(data.vault_credential_id)
```

Set up the subscription in the Console (Manage -> Webhooks) before you need it. An event emitted while nothing was subscribed is never delivered, and subscribing later does not backfill.